`POST https://api.zoom.us/v2/chat/users/me/messages` is the endpoint that the Zoom plugin's team-chat skill gives for sending a message through the Zoom Team Chat API. A message sent this way is posted as the authenticated user. The Zoom plugin is a partner-built Claude plugin in the GitHub repository anthropics/knowledge-work-plugins, and the endpoint appears in its example "Send Your First Message".

```
POST https://api.zoom.us/v2/chat/users/me/messages
```